`hooks path not found: <path>` and `Path not found: <path> (hooks)` are two wordings of the same Claude Code plugin error. Either one means that no file exists at `<path>`, so the plugin's hooks fail to load. You may see them in `claude plugin list` or in the **Errors** tab of the `/plugin` panel. Correct the path, or add the missing file at that location.